A hotel group wants its iPad concierge app to answer guests with Claude Fable 5.2, straight from the device. The organization has legacy zero data retention (Legacy ZDR), and the calls come back as 400 errors. The same workspace also serves a nightly script that uses a Developer API key.

The app authenticates with App Attest, which gives genuine iOS and macOS installations access to the Claude API without an API key, through the beta Claude for Foundation Models Swift package (OS 27 betas). Claude Fable 5.2 is a Covered Model, meaning that it requires 30-day data retention. To allow the app's requests, the group enables 30-day retention for the app's workspace.

The setting reaches further than the app. It also covers the workspace's Developer API key requests, so the nightly script's calls come under 30-day retention as well.